A sales enablement lead wants new hires' demo recordings gathered into themed collections, and her operations analyst is automating how those collections are made, renamed and retired in Zoom. In Zoom Video Management these are playlists. The partner-built Zoom plugin for Claude (anthropics/knowledge-work-plugins) includes, in its oauth skill, a granular OAuth scopes reference that gives the scope string for each endpoint. For the playlists themselves it lists:

```
Create a playlist   video_mgmt:write:playlist
List playlists      video_mgmt:read:list_playlists
Update playlist     video_mgmt:update:playlist
Delete playlist     video_mgmt:delete:playlist
```

Each has a second listed form with an `:admin` suffix, as in `video_mgmt:write:playlist:admin`. The analyst notes that creating, updating and deleting all use the singular `playlist` and differ only in the verb, while the listing endpoint switches to `list_playlists`.